Dev, an operations manager, wants a quiet pilot of Claude in Slack with one team. He doesn't want all 300 colleagues to get a message on day one.

The setting he needs is on the launch step of Claude Tag, which is Claude working in Slack channels on Team and Enterprise plans. The **Let members know they can now tag Claude** toggle starts switched on. Left that way, Claude sends each workspace member a direct message (DM) after launch to help them get started, and those DMs don't count toward usage. Dev turns the toggle off before clicking **Launch Claude Tag**, and the DMs are skipped.

An organization that paired a whole Slack Enterprise Grid has nothing to decide here. Its launch step has no such toggle, launching sends no DMs, and its admin page has no row for them.